"Organizations with restricted changes" is the Claude Tag API's term for organizations that can't add or update Claude Tag Bundle credentials, which Claude uses to work with outside services from Slack. The group includes organizations that store data outside the US. The restriction comes on top of the API's general availability condition: it is in beta and open to Claude Enterprise organizations only.